**The `/returns` command in Claude for Financial Services**

Anthropic's GitHub repository anthropics/financial-services, titled Claude for Financial Services, holds reference agents, skills and data connectors for investment banking, equity research, private equity and wealth management. Its vertical plugins bundle skills, slash commands and data connectors by financial-services vertical. The private-equity plugin includes a slash command, `/returns`, defined in `plugins/vertical-plugins/private-equity/commands/returns.md`. The whole definition is short:

```markdown
---
description: Build IRR/MOIC sensitivity tables
argument-hint: "[company or deal parameters]"
---

Load the `returns-analysis` skill and model PE returns with sensitivity across entry multiple, leverage, exit multiple, and growth scenarios.

If deal parameters are provided, use them. Otherwise ask the user for entry EBITDA, valuation, and financing assumptions.
```

The description gives the purpose, which is to build sensitivity tables for IRR (internal rate of return) and MOIC (multiple on invested capital). The argument hint signals that a user can pass a company or the parameters of a deal.

Two instructions make up the body. The first directs Claude to load the `returns-analysis` skill and to model private equity returns while varying four drivers: entry multiple, leverage, exit multiple and growth scenarios. The second covers inputs. Claude is told to work from deal parameters when the user supplies them, and otherwise to ask for three things: entry EBITDA (earnings before interest, taxes, depreciation and amortization), valuation and financing assumptions.

The repository's README states that nothing in it constitutes investment, legal, tax or accounting advice. Its agents draft analyst work product for review by a qualified professional, and users are responsible for verifying outputs.